With `fallbacks` set on a Claude API request, the value `refusal` in the final `stop_reason` covers more than one model: it means the whole fallback chain refused. The `fallbacks` parameter is a beta option that re-runs a declined request on a fallback model inside the same call. For a `claude-fable-5-2` request with `fallbacks: [{ model: "claude-opus-4-8" }]`, a final refusal indicates that both models declined. TypeScript code still needs a branch for it:

```typescript
if (response.stop_reason === "refusal") {
  console.log("Every model in the chain refused");
}
```